The enterprise review checklist for Agent Skills has eight steps, completed before deploying any Skill from a third party or an internal contributor:

1. Read all Skill directory content.
2. Verify script behavior matches stated purpose, using a sandboxed environment.
3. Check for adversarial instructions.
4. Check for external URL fetches or network calls.
5. Verify no hardcoded credentials.
6. Identify tools and commands the Skill instructs Claude to run.
7. Confirm redirect destinations.
8. Verify no data exfiltration patterns.